An operations assistant runs analyses on several companies over a month and later has to find a particular one for her manager. With the `/competitive-analysis` command in the research-agent demo (anthropics/claude-agent-sdk-demos), she knows where to look. The command file tells the agent to save its report to `files/reports/` with clear naming, and it offers an example pattern:

```
competitive_analysis_[company]_[date].txt
```

The bracketed parts stand for the company analyzed and the date, so a file named this way shows both its subject and its date. The pattern is introduced with "e.g.", which makes it an illustration of clear naming, while the `files/reports/` folder is the stated destination.